**The `skills/list` request**

`skills/list` is the request that a Model Context Protocol (MCP) client sends to discover the skills available on a server that supports the Skills extension. Its result contains a `skills` array.

```json
{
  "jsonrpc": "2.0",
  "id": 1,
  "method": "skills/list",
  "params": {}
}
```

The example uses protocol revision `2026-07-28` or later. It omits `_meta` for brevity, but every request MUST include the required request metadata.